On an Enterprise Admin API key, `write:plugins` permits these Plugins API actions: uploading plugins and versions, choosing which version members are served, changing installation settings, and deleting plugins. Its delete power extends to members' personal plugins. Reading is handled by a different scope, `read:plugins`, which covers plugins, their settings, and downloads of plugin files, and the write scope does not include those reads.